A language-tutoring desktop app written in Rust shows Claude's explanation as it arrives and has a Stop button. The developer searches for a method to halt the reply when a learner clicks it.

In the Anthropic Rust SDK (beta), a stream is cancelled by dropping it. The same rule holds for any other request that hasn't finished. Leaving the loop and dropping the value does the job. In this sketch, `stop_clicked()` is the app's own function:

```rust
let mut stream = client.messages().create_stream(params).accumulate().await?;
while let Some(event) = stream.try_next().await? {
    if stop_clicked() {
        break;
    }
    if let Some(text) = event.text_delta() {
        print!("{text}");
    }
}
drop(stream);
```

If the app instead had an unfinished `client.messages().create(params)` call in progress, dropping that request would cancel it in the same way.